**Getting outside feedback on a new slash command**

For feedback from real users, recruit beta testers and have them run a new Claude Code slash command three ways: bare (`/my-new-command`), with arguments (`/my-new-command arg1 arg2`) and with bad input (`/my-new-command invalid-input`). They score clarity, usefulness and the error message respectively, from 1 to 5. They then answer questions such as "What would you change?" and "Would you use this command regularly?", plus ones on understandability and whether output met expectations. This user acceptance testing template appears in the testing-strategies reference of plugin-dev's command-development skill in anthropics/claude-plugins-official.